**My product manager asks whether "fallback" on the Claude API gives users the same quality of answer. What do I tell her?**

Tell her users will usually get an answer, though not necessarily an equal one. Fallback is what you do after a refusal, a response where a safety classifier declined the request: you send that same request to a different model. It exists for apps that would rather answer than show a decline when the first model says no.

The reason it tends to succeed is that every model has its own safeguards, so a second model can usually answer what the first wouldn't. "Usually" isn't a guarantee. The trade-off she should hear about is that the reply comes from the fallback model, and that model might be less capable than your first choice.